**Go SDK: field name and type for programmatic tool calling?**

Claude API, Anthropic Go SDK. Which field on my tool definition sets up programmatic tool calling? Enum, struct, or string?

**Answer:** The field is `AllowedCallers` on `anthropic.ToolParam`, and it is a slice of plain strings (`[]string`). To name the code execution tool as the caller, write:

```go
AllowedCallers: []string{"code_execution_20260120"},
```

Even with one caller, the value stays a slice, so a bare string won't compile. The string corresponds to the code execution tool declared with `anthropic.CodeExecutionTool20260120Param`, which has to appear in the same `Tools` list as your tool. This is a non-beta field, so no header is involved.